`mcp_message(message)` is the Anthropic Python SDK helper that converts Model Context Protocol (MCP) prompt messages to Claude API message format. Here `mcp_client` is an initialized MCP session:

```python
prompt = await mcp_client.get_prompt(name="my-prompt")
messages = [mcp_message(message) for message in prompt.messages]
```

Its counterparts are `mcpMessages(messages)` in TypeScript, `BetaMcp.Messages(messages)` in C#, `mcp.ToMessage(message)` in Go, `BetaMcp.mcpMessages(messages)` in Java, `BetaMcp::message($message)` in PHP, and `Anthropic::Mcp.message(message)` in Ruby.